`onAssignedToSendCC`, `onClosedCaptionMsgReceived` and `onManualCaptionStatusChanged` are the manual caption callbacks of `IClosedCaptionControllerEvent` in the Zoom Meeting SDK for Windows. As the partner-built Zoom plugin's captions guide describes them, the first is called when the user is assigned to send closed captions, the second when a manual closed caption arrives, and the third when manual caption status changes.

```cpp
virtual void onAssignedToSendCC(bool bAssigned) override;
virtual void onClosedCaptionMsgReceived(
    const zchar_t* ccMsg,
    unsigned int sender_id,
    time_t time
) override;
virtual void onManualCaptionStatusChanged(bool bEnabled) override;
```